**Tagging an argument and naming a tool**

An instruction template can place a user-supplied value inside XML-style tags and also tell Claude which tool to apply to it. In Python, the value enters through an f-string placeholder, and the tool is named in plain words. Claude Academy's Introduction to Model Context Protocol course does both in its `format` prompt for a Model Context Protocol (MCP) server, wrapping `{doc_id}` and naming `edit_document`:

```python
f"""<document_id>
{doc_id}
</document_id>
Use the 'edit_document' tool to edit the document."""
```